An esports league organizer is registering a match-scheduling function with Claude. Treating the explanatory text as a code comment, the developer filled it with "TODO."

On the Claude API that text is the tool's `description`, and it feeds a decision: Claude determines whether to call a tool from the user's request and the description. A captain's message about setting up a scrimmage is weighed against whatever the field says, so the field should state what the tool does.

Anthropic's Python example with `claude-opus-5-6` describes its calendar tool in one sentence. Here it is with a shortened `input_schema`, the JSON Schema for the arguments:

```python
tools = [
    {
        "name": "create_calendar_event",
        "description": "Create a calendar event with attendees and optional recurrence.",
        "input_schema": {
            "type": "object",
            "properties": {"title": {"type": "string"}},
            "required": ["title"],
        },
    }
]
```